"Call this when the user asks about current prices or recent events" is a sentence written for Claude, telling it the circumstances in which a tool applies. Sentences like it belong in every user-defined tool for the Claude API, alongside a detailed account of the tool's function, because Claude bases its decision to call a tool on this text. The place to put such wording is the tool's `description` field.